**Q: I just finished my first MCP server with a couple of tools, and I'd love to poke at it and see whether it works. Is there something for that, or do I have to rig up my own test harness?**

Use the MCP Server Inspector. It is built in, and it gives you a browser-based interface for testing and debugging the functionality of a Model Context Protocol (MCP) server. In Claude Academy's course "Introduction to Model Context Protocol," this is the step right after building a first server with tools using the Python SDK: you test the server with the inspector in the browser, and the lessons on building the MCP client come afterward.